**What governs a request sent with resumption enabled**

Two things are worth knowing about a Claude request that can be resumed with a token. Where another feature describes how to handle a given stop, the resumption fixes for that stop replace those steps. Legally, use falls under your agreement with Anthropic (the Commercial Terms of Service are one example) and the Beta Services section of the Service Specific Terms. Both points apply to Resumable Messages, the Claude Platform beta identified by the header `resumption-2026-10-08`.